A state machine in an event-catering app assumes that once a staff member approves an action, the agent will reply. Late in an expensive job, the approval goes through, the status flips to active, and then the agent goes quiet with nothing new to say.

This order is possible in Claude Managed Agents (beta) when a session has both async tools and a session budget, the hard ceiling on spend at public list rates. An idle event with `requires_action` can come before `budget_reached`. After your confirmation or tool result, the session can go `running` again with no model request, then go idle with `budget_reached`.

The handler should not treat `running` as a promise of new model output, nor `requires_action` as proof that budget remains. It should wait for the next session-level `stop_reason`. If that is `budget_reached`, changing or removing the budget resumes the work that the budget paused.